**Answering two questions from finance**

A developer who runs a podcast-transcript summarizer on the Claude API receives two questions from finance. How much is the summarizer's organization spending, and are the producers actually using their claude.ai access under Claude Enterprise? She starts adding up numbers from her application logs.

Built-in pages cover both questions, one set for each kind of organization. For a Claude Console organization, which is for building with the Claude API, the Claude Console's Usage page at https://platform.claude.com/spending/api-usage and Cost page at https://platform.claude.com/spending/cost show what the organization uses and spends. She takes the spending answer from there.

The producers belong to a Claude Enterprise organization, which is for using Claude apps. Its Analytics dashboard in claude.ai, at https://claude.ai/analytics, shows how people use Claude, so that page answers the second question.